**Reading the size and planes of a raw Zoom video frame**

Converting a raw YUV420 frame to RGB takes five inputs: the width, the height, and pointers to the Y, U and V planes. In the Zoom Video SDK for Windows the sizes come from `GetStreamWidth()` and `GetStreamHeight()`, and the planes from `GetYBuffer()`, `GetUBuffer()` and `GetVBuffer()`.

```cpp
void onRawDataFrameReceived(YUVRawDataI420* data) override {
    int width = data->GetStreamWidth();
    int height = data->GetStreamHeight();
    char* yBuffer = data->GetYBuffer();
    char* uBuffer = data->GetUBuffer();
    char* vBuffer = data->GetVBuffer();
}
```

All five getters are methods of the frame type `YUVRawDataI420`.